Developers who build their own tool search for the Claude API should not copy the block that Anthropic's built-in search emits. That format, `tool_search_tool_result`, is used internally on the server side. To tell Claude which tools a client-side search found, answer Claude's call like any other tool call and list the tool names as references in the content:

```json
{
  "type": "tool_result",
  "tool_use_id": "toolu_your_tool_id",
  "content": [{ "type": "tool_reference", "tool_name": "discovered_tool_name" }]
}
```

The shape is always an ordinary `tool_result` containing `tool_reference` blocks.